Giving sellers and their managers one common context for a deal is the aim of tagging @Claude in a deal channel. A tag can ask for a draft mutual action plan, the customer's requests from the most recent call, or the current state of deals. Larger work, a quarterly business review for example, proceeds in the background and is shareable in a thread. Anthropic offers this in beta under the name Claude Tag.